`ZM_RTMS_LOG_LEVEL`, `ZM_RTMS_LOG_FORMAT` and `ZM_RTMS_LOG_ENABLED` are the environment variables that control logging in the Zoom RTMS SDK, the library for receiving live media from Zoom meetings. The partner-built Zoom plugin's RTMS SDK quickstart (anthropics/knowledge-work-plugins) lists five levels: error, warn, info, debug and trace. The format is either progressive or json, and the enabled flag is shown set to `true`.

```bash
ZM_RTMS_LOG_LEVEL=info      # error, warn, info, debug, trace
ZM_RTMS_LOG_FORMAT=progressive  # progressive or json
ZM_RTMS_LOG_ENABLED=true
```